**Telling archived and paused deployments apart in Terraform**

An archived Claude Managed Agents deployment cannot be identified by its status alone, because it still shows `active`. In the Anthropic Terraform provider's `anthropic_beta_deployments` data source, the marker is `archived_at`, which holds the archive time and stays null otherwise. The only other computed status is `paused`, and the explanation for that state is in `paused_reason`, which has a value only and always when the deployment is paused.

```hcl
data "anthropic_beta_deployments" "all" {
  include_archived = true
}

output "archived_ids" {
  value = [for d in data.anthropic_beta_deployments.all.items : d.id if d.archived_at != null]
}
```